**Q: I've just installed the Salesforce Development plugin from the Claude marketplace. I assume I have to describe my project setup and org to Claude Code myself before it can help?**

No, the plugin is built to handle that step. Its listing says that when you open Claude Code in a Salesforce DX project, the Salesforce Development plugin auto-detects your environment and injects org context, meaning information about your Salesforce org. From there it assists through three channels: validated skills, the Salesforce CLI, and Salesforce-hosted MCP servers. The setup does ask you to authorize your org beforehand, which you do with this command:

```
sf org login web
```